A Model Context Protocol (MCP) server's tools can change, so a request may end up naming a tool that the server doesn't have. The Claude Messages API allows for this in the beta MCP connector. If the server below has no `delete_all_events` tool, the name still passes validation, and a misspelled name would pass as well.

```json
{
  "type": "mcp_toolset",
  "mcp_server_name": "google-calendar-mcp",
  "configs": {"delete_all_events": {"enabled": false}}
}
```

The rule is that unknown tool names are allowed as keys in an `mcp_toolset`'s `configs` object.